`anthropic-user-profile-id` is the Claude API request header that attributes a request to an end customer. Its value is the customer's user profile ID (a `uprof_` ID), and it goes on every request made for that customer. The SDKs and the `ant` CLI provide a `user_profile_id` argument for it, cased to match each SDK. In Python, with `profile` returned by `client.user_profiles.create`:

```python
message = client.messages.create(
    model="claude-opus-5-6",
    max_tokens=16000,
    messages=[{"role": "user", "content": "Hello"}],
    user_profile_id=profile.id,
)
```